Four of the five platforms that host Anthropic's verification-only model share a single identifier. A verified organization enters `claude-mythos-5-2` on the Claude API, on Microsoft Foundry, and on both versions of Claude Models on Google Cloud, whether Google managed or Anthropic managed. The exception is Amazon Bedrock (bedrock-runtime), where the string to use is `global.anthropic.claude-mythos-5-2`. Both strings point to Claude Mythos 5.2.